**Receipts: an impact report for Claude Code users**

Receipts is a plugin for Claude Code, listed in the Claude plugin marketplace, that writes a personal impact report about one person's use of Claude Code. It is meant for two situations: justifying that usage to a manager, and preparing a self-review.

The report addresses three subjects. It records what the user shipped. It identifies the projects that received that work. And it gives each project's share of the user's Claude Code usage, so a reader can see how the total was divided among projects.

Two local records supply the material. The first is the set of Claude Code session transcripts kept on the user's machine in `~/.claude/projects`. The second is the user's local git history. Receipts reads the transcripts, takes note of the projects that they mention, and runs git commands in those projects so that the two records can be cross-referenced. These git commands are read-only, meaning that they look at a repository's history without changing it.

Because the transcripts determine where git is run, the projects examined are the ones that appear in the user's Claude Code sessions. The finished report brings both records together into one account of shipped work, the projects it went to, and how usage was split among them.